A developer at a consulting shop has one working query engine per company report. He has been writing `if` statements that look for a company name in the question to pick an engine, and he wants to label each engine with what it covers.

LlamaIndex's `QueryEngineTool` wraps a query engine as a tool, and `ToolMetadata` gives it a name and description. Both come from `llama_index.core.tools`. The Claude Cookbook recipe published March 1, 2024, using Claude Opus 5.5, prepares sources for `SubQuestionQueryEngine` this way in Python, where `lyft_engine` is a query engine over Lyft's 2021 10-K:

```python
from llama_index.core.tools import QueryEngineTool, ToolMetadata

QueryEngineTool(
    query_engine=lyft_engine,
    metadata=ToolMetadata(
        name="lyft_10k",
        description="Provides information about Lyft financials for year 2021",
    ),
)
```

A second tool named `uber_10k` wraps the Uber engine. The recipe's log prefixed each sub-question with a tool name, such as `[lyft_10k]`.